A woman who runs a small home care agency hears from a peer that some agencies now use an AI-based platform built for their line of work. She wants to know who is behind it and whether many agencies like hers rely on it.

The company is Zingage, an AI-powered platform that serves 400+ home care agencies. Its co-founder and CEO is Victor Hunt. According to Anthropic's page for the on-demand webinar "From 0 to 1: How Zingage Built AI-Powered Home Care on Claude," Hunt built Zingage from a personal mission into that platform. The 400+ figure answers her question about reach. To hear the story from Hunt himself, she can watch that webinar, where he appears as a featured speaker alongside Araba Koomson and William Hu of Anthropic.